**Change request: remove sampling fields before adopting API version `2026-10-21`**

*Summary.* Our product-description service calls Claude Sonnet 4.6 without thinking on Claude API version `2023-06-01`. It sends this fragment today:

```json
{
  "model": "claude-sonnet-4-6",
  "max_tokens": 1024,
  "top_p": 0.8,
  "top_k": 40
}
```

*Why it works now.* On `2023-06-01` with thinking off, Claude Sonnet 4.6, Opus 4.6, Opus 4.5 and Haiku 4.5 take `top_p` from 0 to 1 and `top_k` of 0 or more. Pairing `top_k` with `top_p`, or with `temperature`, is allowed.

*Why it breaks.* Version `2026-10-21` accepts none of `temperature`, `top_p` and `top_k`, on any model. Each of them returns a 400 error there.

*Proposed change.* Delete both fields, then switch the version.

*Alternatives considered, all on `2023-06-01`:*

- **Enable thinking and keep the fields.** Rejected. With thinking, those four models refuse `top_k` and narrow `top_p` to 0.95–1, so both current values fail.
- **Move to a Claude 4.7 or later model, or Mythos Preview.** Rejected as a way to keep the fields. These models refuse `top_k` and accept only 0.99 for `top_p`. On Claude 4.7 and later models, even 1 returns a 400 error, although the field's description allows 0.99 or more.
- **Send defaults for everything.** Rejected. A request holding both `temperature` and `top_p` returns a 400 error even at default values, on the four models above, on Mythos Preview and on Claude 4.7 and later models.

*Risk.* Shared code that fills in sampling fields automatically must be removed along with the explicit values.